**Q: A tool on my MCP server ran twice for one call from our self-hosted Claude Managed Agents deployment. The tool calls a backend, and I pass the backend's 401 straight through. Related?**

It can be. Once a tool has started, your MCP server should report any failure as a tool error, not as `401` or `403`. Otherwise the deployment can send the request again, and the tool runs twice.

Reserve those statuses for the token check that happens before you act. With access tokens that the deployment obtains through workload authorization grants (JWTs that it signs and trades at your authorization server), answer `401` to a missing or invalid token and `403` to a missing scope. Convert your backend's failure into a tool error.